**Bright Data plugin**

Bright Data is a plugin listed in the Claude marketplace that integrates Bright Data's web infrastructure into Claude Code. Once it is in use, the Claude Code agent can work with the web in four ways: scraping webpages, searching Google, extracting structured data from major websites, and calling MCP tools for browser automation and data collection. The tagline of its listing opens with the summary "Web scraping, Google search, data extraction & MCP via Bright Data."